# How to add a third tool to the orchestration agent's main loop

Anthropic's Python orchestration-mode example for the Claude API gives its main agent two tools: `Workflow`, which fans subtasks out to subagents, and `bash`, which runs model-written commands locally with no sandbox. These steps add a tool of your own, here called `lookup_ticket`.

**1. List it on every request.** The loop streams each request with `client.messages.stream(...)` and passes `tools=[WORKFLOW_TOOL, BASH_TOOL]` whether the mode is on or off, alongside a fixed `system`, effort, `max_tokens=64000` and timeout. Add your definition to that list unconditionally.

**2. Return the same pair.** `run_workflow` and `handle_bash_block` both return `(output, is_error)`. Decide deliberately what counts as an error: `run_workflow` sets the flag only when no usable subtask arrived, and reports subagent exceptions and overflow as text in a successful result.

**3. Put your case below the guard.**

```python
match block.name:
    case _ if response.stop_reason == "max_tokens":
        output, is_error = "cut off at max_tokens, so not run", True
    case "Workflow":
        output, is_error = run_workflow(self.model, block.input.get("subtasks", []))
    case "bash":
        output, is_error = handle_bash_block(block)
    case "lookup_ticket":
        output, is_error = handle_ticket_block(block)
    case _:
        output, is_error = f"unknown tool: {block.name}", True
```

Because the guard is first, a call from a truncated response is answered with an error and never executed.

**4. Leave the surrounding flow alone.** A `pause_turn` response repeats the request before dispatch is reached. The loop returns its text unless the stop reason is `tool_use` or `max_tokens` and a `tool_use` block exists. Each pair becomes a `tool_result` whose `tool_use_id` is `block.id`, and one user message carries them all. `MAX_MAIN_TURNS` bounds the iterations.